A robotics firm tried a new certificate authority (CA) on its Claude Enterprise MCP tunnel, then rolled back to the previous one. A week later, the engineer is listing which certificates belong on the tunnel and plans to leave out the abandoned CA, since the team no longer intends to use it.

Whether to leave it out depends on what the proxies might still serve. In the tunnel check, if you went back to the old CA and a proxy might still serve a certificate from the new one, add the new CA's fingerprint to the list of expected CAs. That includes a proxy on an added host. The engineer can't rule this out for the firm's added host, so the fingerprint goes on the list that the Owner compares with **Certificates**. Revoking a CA makes requests fail immediately on any install that still uses it.